**Q: My agent was halfway through a task in Claude Managed Agents and then just stopped. No exception, the session is sitting there idle. Could a refusal do that?**

It could. In Claude Managed Agents, a refusal (a decline that is reported with the type `refusal`) ends the current turn, and the session then goes idle. A quiet stop partway through a task matches that behavior.

To confirm it, look at the `session.status_idle` event, which reports the refusal. If `stop_reason.type` or `stop_details.type` is `refusal`, the turn was refused, and one of the two fields may be the only place it shows. When async tools are in use, an idle event can also repeat an earlier refusal, so make sure the one you found belongs to this turn.